**`invalid_request_error` in a Message Batch**

`invalid_request_error` is an error type that can appear on an `errored` result in a Message Batch, a group of requests sent to the Claude API together. It means that something in the request's format or content isn't valid. Two examples are a missing `max_tokens` and a field that batches don't support, like `stream`. Fix the request first, then send it again in a new batch.